# Worked example: three organizations approve Claude centralized management

A company wants centralized management (beta, Enterprise plans), which gives its parent organization a console at admin.claude.com. Three child organizations sit under the parent. Priya is Primary Owner of a Claude Enterprise organization, Tom is Primary Owner of a Team organization, and Lena is an Admin of a Console organization. Those positions make each of them an eligible admin, so any of the three could begin.

**Priya starts setup.** She proposes herself as a parent admin. Starting counts as approval for the Enterprise organization, the only one she administers. Had she administered all three, the parent would have enrolled at once, and enrollment can't be reversed.

**Tom approves** for the Team organization.

**Lena nominates herself** from the Console organization. The list of proposed admins has changed, so every child organization is asked to approve again, including Priya's and Tom's.

**Tom doesn't respond.** Priya and Lena approve the new list and remind him. If the Team organization still hasn't approved after seven days, an eligible admin from another organization may be able to approve for it. Tom approves before then, and because his is the last approval, it enrolls the parent.

**Result.** Priya and Lena are both still eligible at completion, so both become parent organization *owners*, even though setup described them as proposed admins. An owner can do everything at the parent level, including picking owners and admins, and a parent always needs one or more. On the Admin roles page Priya adds a colleague as a parent organization *admin*, who can do everything at the parent level apart from choosing owners and admins. Neither role alters permissions inside the child organizations.